Pausing someone in an Apollo.io outreach sequence is done by re-adding the contact with `status: "paused"` together with an `auto_unpause_at` date, while removing specific contacts goes through `mcp__claude_ai_Apollo_MCP__apollo_emailer_campaigns_remove_or_stop_contact_ids`. A user may also ask for another batch of leads or review the sequence and everyone enrolled in it. These four options make up the eighth and final step of `sequence-load`, a skill in the partner-built Apollo plugin for Claude Code and Cowork.